# Decision guide: who acts on billing matters in Claude for government

An organization owner can see several things on the Claude for government **Billing** page that someone else controls. Most answers depend on the billing account, the funding pool that pays for one or more organizations in a tenant and from which usage on self-managed seat tiers is drawn directly.

| What you need | Who acts |
|---|---|
| More credit in the account | Anthropic adds it; tenant administrators arrange the funding, so contact them |
| A different spend cap | Your tenant administrator |
| Different seat numbers, where tenant administrators manage the account | A tenant administrator |
| Different seat numbers, where your organization manages the account | A Primary Owner of your organization |

**If spending has stopped,** look at the spend caps listed on the page. A cap of $0 pauses your organization's spending from the account. The Billing page displays caps but cannot change them.

**If you need more or fewer seats,** find out who manages the billing account, since that party can change the allocation shown under **Seats**. When it is your organization, a Primary Owner sees the account's seat pool, enters a number for each tier and clicks **Save**. The change applies immediately, although a save can be refused.

**If you are judging when to ask for credit,** read **Expiring next** under the balance. For credits that expire within 30 days, it gives the amount expiring next and the last usable day in UTC, such as "$5,000.00 expires on Mar 31, 2027".